A recipe chatbot built on the Claude API shortened old messages to keep requests small. Chats began returning a 400 error saying a thinking block, meaning Claude's returned reasoning, is "bound to a different conversation." The developer added retries, then removed the shortening code, yet the same chats keep failing.

Retries cannot help, because the identical history is rejected in the identical way. The code fix does not rescue a chat whose stored history still contains the edit.

Those chats need one of two repairs. Either send the `thinking-binding-controls-2026-08-01` beta header with `thinking.block_binding.prefix_mismatch_behavior` set to `"drop_block"` on the retry and all later requests, or strip the named block and every later `thinking` and `redacted_thinking` block and keep them out. For new chats, prevention is an append-only history: add turns at the end and leave earlier content unchanged.